**I've never joined one of these, so I'm curious: if I watch a session of the Anthropic and Google Cloud webinars on Claude, what will actually be in it? Is it a broad overview each time?**

Expect something narrower than an overview. In the "Build faster with Claude on Google Cloud" webinar series, every session takes up one specific implementation topic. Three elements make up a session. There are live technical demonstrations. There are implementation patterns for building production-ready Claude use cases on Google Cloud. Finally, there are answers to top developer questions from the community, meaning the questions that developers most commonly ask. Anthropic and Google Cloud built the series for developers moving from prototype to production.